An IT administrator at a robotics startup handled the claude.ai side of an upcoming default change and assumed the job was finished. A colleague points out that developers also add servers by hand and through plugins, and that nothing in the laptop policy mentions them.

The gap concerns MCP skills in Claude Code, the skills that Model Context Protocol servers provide. On January 21, 2027, they turn on by default for Team and Enterprise members who sign in with `/login`. If `disableDirectMcpSkills` is left unset, skills from non-connector servers, plugin servers included, turn on in terminal, VS Code, and local Desktop app sessions that run Claude Code v2.1.347 or later.

To prevent that, the administrator sets `disableDirectMcpSkills` to `true` before January 21. Doing so through a managed settings file or MDM policy also turns off these servers' skills for other sign-ins, such as API keys.